**Q: I've run bids for years and always map the requirements before anyone writes a paragraph. Is that the order Anthropic's grant-rfp-writer skill sets for Claude too?**

Yes. The grant-rfp-writer skill in Anthropic's small-business plugin tells Claude to build the compliance matrix before writing prose. The matrix lists every requirement in the solicitation, maps each one to a section of the response and gives it a status. The skill's reason is that a missing required form scores zero regardless of how good the narrative is. It adds that evaluators are usually required to reject such a submission rather than allowed to overlook the gap, so a strong technical approach does not make up for an absent form.